Before an interventional trial of an FDA-regulated product starts enrolling, it has to be registered, a requirement set by FDAAA 801. After the study is completed, there is a one-year deadline for submitting results. Regulatory affairs professionals can ask Claude to help verify registration compliance for such products. The registry where these records are held is ClinicalTrials.gov, and Claude reaches it through the ClinicalTrials.gov connector.